**Minimal TypeScript for hooking an MCP server up to a Claude Managed Agents agent, please. One config entry or more?**

Two entries, both inside `client.beta.agents.create`, linked by a shared name. The first, in `mcp_servers`, gives the server's type, name and URL. The second is an `mcp_toolset` item in `tools` whose `mcp_server_name` repeats that name.

```typescript
const agent = await client.beta.agents.create({
  name: "MCP Agent",
  model: "claude-opus-5-6",
  mcp_servers: [
    { type: "url", name: "my-tools", url: "https://my-mcp-server.example.com/sse" },
  ],
  tools: [{ type: "mcp_toolset", mcp_server_name: "my-tools" }],
});
```

Notice that `"my-tools"` appears in both places. Leave tokens and keys out of the `mcp_servers` entry: authentication goes in a vault, which a session attaches with `vault_ids`. Create the agent once during setup and keep its ID for later sessions.